`commit.md`, the Claude Code custom slash command stored at `.claude/commands/commit.md` in the claude-agent-sdk-python repository, limits its tools with an `allowed-tools` line in its frontmatter, the settings block at the top of the file:

```
allowed-tools: Bash(git add:*), Bash(git status:*), Bash(git commit:*)
```

Three entries appear on that line, all for the Bash tool. They cover `git add`, `git status` and `git commit` commands, and no other command is listed.